**Questions and answers: "How Anthropic's marketing team uses Claude Cowork"**

*What kind of event is it, and who presents the demos?*
It is an on-demand Anthropic webinar. Austin Lau from Anthropic's growth team gives the demos, showing three of the workflows he runs every week in Claude Cowork. These are a live reporting dashboard, a Google Ads search term audit, and a morning briefing.

*Does it address when to use Cowork and when to use chat?*
Yes. Before the demos, Lau shares how he decides which work belongs in Cowork versus chat.

*Does the Google Ads workflow edit an account on its own?*
No. As Anthropic describes it, the search term workflow mines the user's Google Ads account and flags negatives, giving reasoning for them. It then holds off until the user approves, and it changes nothing before that approval.

*What does the dashboard replace?*
It replaces the repeated pulling of numbers. Anthropic calls it "a live dashboard your team opens instead of re-pulling numbers," and it includes drill-downs by channel.

*Is there guidance for viewers who want similar workflows for themselves?*
Anthropic lists this among the things viewers will learn. The webinar offers practical answers on connectors, on scheduling, and on getting workflows like these running on a viewer's own accounts.

*Who else is featured?*
Emily Holman, who works in Product Marketing at Anthropic, is the other featured speaker alongside Lau.